Platform availability of the text editor tool, which lets Claude view, create and edit files, extends past the Claude API. The tool is stable on Microsoft Foundry and on Claude Platform on AWS. It is stable on Amazon Bedrock and on Amazon Bedrock (bedrock-runtime). It is also stable on Claude Models on Google Cloud, in the Anthropic managed form and in the Google managed form. On the Claude API itself the status is stable as well.